# Code Review: A Custom MCP Client Class in Python

The change under review adds two methods to a custom Model Context Protocol (MCP) client class that wraps a Client Session from the MCP Python SDK.

```python
async def list_tools(self) -> list[types.Tool]:
    result = await self.session().list_tools()
    return result.tools

async def call_tool(
    self, tool_name: str, tool_input: dict
) -> types.CallToolResult | None:
    return await self.session().call_tool(tool_name, tool_input)
```

**On the structure.** The split follows the design used in the Claude Academy course "Building with the Claude API". The Client Session comes from the SDK and is the real connection to the MCP server. The surrounding class is the developer's own code, and its purpose is to make that session more convenient to work with. Both methods reach the server through `self.session()`.

**On keeping the wrapper.** Each method is so short that the class might look unnecessary, but it should stay. A Client Session requires proper resource cleanup once it is no longer in use, and the custom class is what takes care of that automatically.

**On `list_tools()`.** The method does not return the session's result unchanged. It awaits the built-in `list_tools()` function of the session and returns `result.tools`, which agrees with the declared type `list[types.Tool]`. Callers receive the tools themselves.

**On `call_tool()`.** Here the session's result is passed straight back. The arguments `tool_name` and `tool_input` identify the tool and carry the input parameters that Claude provided, and the method sends them on to the MCP server, where the tool is executed. The annotation `types.CallToolResult | None` allows for `None` as well as a result object.

**Verdict.** Approved as written.